# Lab exercise: hand off a slow inventory count with async tools

**Scenario.** An application on the Messages API gives Claude a tool that counts stock across warehouses, and the count is slow. The goal is for Claude to carry on with other parts of the task in the meantime. Async tools, launched on the Messages API on December 9, 2026, were built for this case.

**Step 1: confirm support.** Async tools work only on certain platforms and models. On the Claude API, look up your model in the Models API and read `capabilities.async_tools.supported`. Update to the latest version of the SDK to get the types.

**Step 2: declare the wait tool.** The launch introduced a wait tool, which your application lists in `tools` alongside the inventory tool. On a model that supports async tools, Claude calls it when it has nothing else to do or say until a result arrives.

**Step 3: answer at once.** When Claude calls the inventory tool, start the count and reply right away with a `tool_result` block that contains this field:

```json
"status": "running"
```

Claude keeps working after it receives the block.

**Step 4: deliver the outcome.** Send the tool's result when the count is ready.

**Extension: Claude Managed Agents.** A Managed Agents version of async tools launched the same day, in beta. You turn it on when you create a session, with this setting:

```json
"async_tools": {"type": "enabled"}
```

The agent can then keep working and respond to your messages while its tool calls run. The setting changes how your client answers tool calls, so review the client's tool-handling code before you enable it.